**New to the Claude API: what do "alias" and "pinned snapshot" mean for model names?**

*First week on this. I know the string for Claude Sonnet 5.5 on the Claude API is `claude-sonnet-5-5`, but teammates keep mentioning aliases and snapshots and I'm lost. Is there something I can read?*

Yes. Claude Platform has a page titled "Model IDs and versioning" that explains how model IDs, aliases and pinned snapshots work:

https://platform.claude.com/docs/en/about-claude/models/model-ids-and-versions

The string you have is a model ID, the identifier that names a model. It can vary by platform: Claude Sonnet 5.5 is `claude-sonnet-5-5` on the Claude API and `anthropic.claude-sonnet-5-5` on Amazon Bedrock. For the two terms your teammates use, aliases and pinned snapshots, "Model IDs and versioning" is the page to read.